**Q: I'm a solo practitioner about to set up my first matter with the claude-for-legal litigation plugin. What will it ask me, so I can have the details ready?**

Running `/litigation-legal:matter-workspace new <slug>` in Anthropic's litigation-legal plugin starts a short intake interview with seven items:

1. **Client:** the party you represent, or the internal business unit if you are in-house.
2. **Counterparty:** the other side, which may be several parties.
3. **Matter type.**
4. **Confidentiality level.**
5. **Key facts:** 2–5 sentences on what the matter is about, who the stakeholders are and what is at stake.
6. **Matter-specific overrides to the practice playbook**, for example "client requires 24-month LoL cap not 12".
7. **Related matters:** the slugs (short hyphenated matter names) of any connected matters.

Your answers become the matter's `matter.md` file.